**Welcome note to a new engineer on the C# team**

Hi Priya,

You'll spend your first weeks in our C# service that calls the Claude API, so here is how we look things up.

Bookmark `https://github.com/anthropics/anthropic-sdk-csharp` and open its `examples/` directory. Anthropic keeps such a directory in each of its eight SDK repositories: Python, TypeScript, Java, Go, Ruby, C#, PHP and Rust. The files in it are programs that you can run.

You told me that TypeScript is your strongest language, and you may be tempted to read a TypeScript example and rewrite it in C#. Please don't rely on that for exact syntax. The C# repository shows how the C# SDK itself expresses a feature, so start from the C# program and adapt it to our service.

Your first ticket concerns refusal fallback, meaning falling back when a request ends in a refusal. C# is one of the seven languages whose repository includes the refusal-fallback / `fallbacks` examples; the other six are Python, TypeScript, Java, Go, Ruby and PHP. Rust is the exception. Its repository has runnable examples but not these, so don't go looking for a Rust counterpart.

One more habit is worth forming early. Our coding assistant uses the claude-api skill, which carries cached, language-specific files, and a cached file can be out of date. The current Claude Platform documentation lives on platform.claude.com and in the SDK repositories on GitHub. When something the assistant tells you looks stale, check it there before you build on it.

See you Monday,
Tomasz